**What if the contract is just called "Agreement"?**

The `/commercial-legal:review` skill in Anthropic's Commercial Counsel plugin (claude-for-legal repository) has a fallback for that case. Normally it picks a review skill, such as nda-review or vendor-agreement-review, from the titles of the main document and its exhibits. When the structure is still genuinely ambiguous after the titles have been read, Claude is told to read the first two pages of the body to resolve the question, "then stop and route." A document titled "Agreement" with no exhibits listed is the skill's own example of such ambiguity.